**Can the allow button on my connector's permission screen be a plain link?**

Make it a form instead. The permission screen is where a person lets an OAuth client such as Claude access their account with your product. For signing in with Claude (beta), its allow button should submit a `POST` form, and that form should fall under your cross-site request forgery (CSRF) protection. Tie the CSRF token to the session.

Block framing as well, so that other sites can't display the screen inside a frame. These measures help make sure that the account the person sees on the screen is the account that gets connected to Claude. They go together with a check that the account ID submitted in the form matches the account logged in to that browser's session.